**Design note: size limits and timeouts in Claude Code 2.1.280**

Several changes in Claude Code 2.1.280 (September 22, 2026) dealt with what happens when content is large or a step runs long. One made a limit adjustable, and the others marked or reported the event.

**An adjustable cap.** MCP (Model Context Protocol) tool descriptions and server instructions have a 2,048-character cap. The release added the environment variable `CLAUDE_CODE_MAX_MCP_DESCRIPTION_LENGTH` to change it. Its scope is the whole session: the value holds for every MCP server, including those whose descriptions were never the concern.

**A reported cut.** Code Review takes instructions from a file named REVIEW.md. Its check run was improved to say when those instructions were cut or left out of a review for exceeding a size limit, and the message names both the file and the limit.

**A marked paste.** In the VS Code extension's chat box, a paste began to be marked once it runs over 800 characters or over 2 line breaks, which lets Claude distinguish pasted material from typed words. Invisible Unicode formatting and tag characters were also removed: from pasted text with a notice, and from anything else before sending.

**Measured hook output.** The OpenTelemetry event `hook_execution_complete` gained hook output sizes and the number of oversized outputs that were saved to a file.

**A named timeout.** When a UserPromptSubmit hook times out, the notice and the debug log were changed to name the hook command responsible. A project with several such hooks can identify the slow one directly from that notice.